## `application/octet-stream` on the first call of an upload

A connector's MCP server can see `application/octet-stream` on a file of a type that it supports, because Claude sends that value whenever it doesn't know the type from the file's name or first bytes. Let the value through on the first of the upload's two calls, when no bytes have arrived yet. Do the same for `text/plain` if the tool handles text files, such as JSON. Inspect the actual bytes when Claude calls the second time. The field in question is `mimeType`, part of the file argument used with the experimental `io.modelcontextprotocol/files` extension.